**Following one request: who checks what under SEP-2243**

A `tools/call` request over the Model Context Protocol (MCP) Streamable HTTP transport can pass through three parties, and SEP-2243 gives each a different job. The proposal dates from 2026-02-04, is Final, and stands as a historical record, so the current MCP specification decides what is required today.

**Stop 1, the client.** It copies the JSON-RPC `method` into the `Mcp-Method` header and the tool name into `Mcp-Name`. If the tool's schema marks a parameter with `x-mcp-header` and a value is provided, the client MUST also include the matching `Mcp-Param-{Name}` header.

**Stop 2, an intermediary that rate-limits by tenant.** Because it enforces policy from mirrored headers, it SHOULD look at `MCP-Protocol-Version` and confirm that the version is one requiring header–body validation. With an older version, or no such header, it SHOULD reject the request instead of relying on values that nothing validates. For validation failures it MUST send a suitable HTTP error status, for example `400 Bad Request`, though it may skip the JSON-RPC error response that a server owes.

**Stop 3, the MCP server.** In Python's Flask, the proposal illustrates header routing as manual dispatch from a single route:

```python
@app.route('/mcp', methods=['POST'])
def mcp_handler():
    method = request.headers.get('Mcp-Method')
    if method == 'tools/call':
        return handle_tools_call(request)
    elif method == 'resources/read':
        return handle_resources_read(request)
    # ... etc
```

This request takes the `'tools/call'` branch. Dispatch is only part of the work, since the server MUST validate that the custom header matches the body. Headers defined through `x-mcp-header` get no lighter treatment than `Mcp-Method` or `Mcp-Name`, because the same validation rules cover both kinds.